**I've been catching every error from thread continue requests and starting a fresh thread. Is that too broad?**

It is. With hand-written message threads on the Claude Messages API (beta `message-threads-2026-08-12`), three error codes on a continue request call for a replay: `thread_not_found`, `thread_already_continued` and `thread_continue_in_flight`. A replay sends your full history plus the new messages in a new `thread={"type": "create"}` request. A fourth code, `thread_unsupported_request`, means you stop using a thread. Re-raise anything else. In Python, with `code` read from `error.details.error_code` inside the `except` block:

```python
if code == "thread_unsupported_request" or (code == "thread_not_found" and replayed):
    threaded = False
elif code not in ("thread_not_found", "thread_already_continued", "thread_continue_in_flight"):
    raise
```

The `replayed` flag is true when the last reply came from a replay, and `threaded = False` turns threading off.